An operations team runs a warehouse assistant in Go, with conversations that last a full shift. The developer enabled compaction, the Claude API feature under the `compact-2026-01-12` beta that puts a summary in a special content block. Now she wants a dashboard counter for how often that happens, and her first attempt guesses from changes in message length.

The response itself gives a direct signal. In the Anthropic Go SDK, a response from `client.Beta.Messages.New` has a `Content` slice of blocks. Calling `AsAny()` on each block and type-asserting to `anthropic.BetaCompactionBlock` tells her whether it is a compaction block.

```go
for _, block := range resp.Content {
    if _, ok := block.AsAny().(anthropic.BetaCompactionBlock); ok {
        compactionCount++
    }
}
```

The loop discards the block's value with `_` and records only that it appeared. The summary can hold secrets, so it should not be shown or logged.